Yesterday the agent list showed a wine-pairing helper. Today, in a newly opened terminal, the same command doesn't seem to reach the local server at all, and its developer is puzzled.

The `ant` CLI reaches a self-hosted Claude Managed Agents server only when `ANTHROPIC_BASE_URL` and `ANTHROPIC_API_KEY` are set. Without them, `ant` calls the hosted service. For the Docker Compose stack, she sets both from the `compose` directory:

```bash
export ANTHROPIC_BASE_URL=http://127.0.0.1:8400
export ANTHROPIC_API_KEY=$(grep '^CMA_SERVER__API_KEY=' .env | cut -d= -f2)
```

The key here is the server API key, `CMA_SERVER__API_KEY`, and not her Claude API key. In a shell that doesn't keep variables between commands, both are set again in each `ant` command. She keeps this terminal for `ant` and runs `docker compose` in another one, because `docker compose up` here would pass these variables to the server.